Your company, not Anthropic, has decided to suspend an end customer, and their Claude Platform user profile should reflect it. `enforcement_status` is the wrong place, because Anthropic sets that field. This Python example writes the suspension and, by passing an empty string, removes the `trial_cohort` metadata key too:

```python
client = anthropic.Anthropic()

profile = client.user_profiles.update(
    profile_id,
    external_user_details={"account_status": "suspended"},
    metadata={"trial_cohort": ""},
)

print(profile)
```

Here `profile_id` is the stored `uprof_` ID, and the field that records your decision is `external_user_details.account_status`.